Does it matter whether a Claude app's eval is a script or a test suite? Far less than whether the owner recognizes the inputs as the cases they care about and agrees that the grades measure the right thing. An eval here means inputs, a way to run the app on them and a way to grade the outputs. The owner's agreement on inputs and grades is the priority in the `/claude-api build-eval` workflow of the `claude-api` skill.